**Claude Opus 5.6 and Claude Fable models for App Attest apps**

Claude Opus 5.6 and the Claude Fable models became callable from a new group of clients on January 5, 2027: apps that use App Attest. The change named two operating systems, iOS and macOS. An app on either system qualified on the condition that it used App Attest, and it could then call those models on Claude Platform.